**Continuing in Claude Code without signing in to claude.ai again**

An expired claude.ai login doesn't force a new claude.ai sign-in. A Claude Code user can move usage to a different billing route instead: switching to Claude Console billing. On Team and Enterprise plans, check with an administrator first, because an organization can limit the credentials its members are allowed to use. Keep in mind, too, that if you pick up a previous conversation under the new billing, the messages already in it go to your Console organization.